# Before and After Hostinger Horizons: A Comparison

Hostinger Horizons is the Claude-powered website and app builder that Hostinger launched with Anthropic. The change it was meant to bring matters most for one group: business owners and creators who know their own fields well but lack coding skills, design expertise and/or technical knowledge. They make up at least half of Hostinger's customer base. The table draws on Anthropic's case study of the company.

| Aspect | Before Horizons | With Horizons |
|---|---|---|
| Nature of the task | A days-long technical challenge | A conversational process that takes minutes |
| Getting started | A steep learning curve in traditional web builders | Users describe the idea in their own words |
| New users | Many abandoned projects in frustration before finishing or launching | Early-stage churn (new users leaving) shrank |
| Market | Some creators couldn't navigate traditional builders | The addressable market expanded to include them |

Dainius Kavoliunas, Head of Product for Hostinger Horizons and the project's leader, tied the learning curve to lost customers, saying that "this technical friction was driving substantial early-stage user churn." Making the existing platform easier to use wasn't enough, because the departing users wanted to state their vision in natural language and see the site or app appear instantly.

Kavoliunas labels the new promise "no code, no wait." Within minutes a user receives a unique, fully functional website with professional copy, optimized layouts and design, can iterate on it with the Horizons agent, and publishes with one click. "Before, we offered tools that made a complex process easier," he said. "Now, we offer a product that entirely removes complexity."